Suppose a PHP script logs a line every time Claude declines a request made through the Claude API. A check on the stop reason alone is half of the guard, because the pattern used with the Anthropic PHP SDK also rules out a null details object before touching its properties. The condition joins a strict comparison of `$message->stopReason` against `'refusal'` with a null check on `$message->stopDetails`.

```php
if ($message->stopReason === 'refusal' && $message->stopDetails !== null) {
    echo $message->stopDetails->category;
    echo $message->stopDetails->explanation;
}
```